**Blast Radius: Claude Code version requirement**

Blast Radius is a mod in the anthropics/claude-code-playground repository that holds a risky shell command and shows what it would change before it runs. It requires Claude Code 2.1.287 or later, the versions where mods load by default. A mod is a Claude Code plugin with a hooks module that can change what Claude Code does and draw its own UI. According to its README, Blast Radius was built and tested on 2.1.280, and this check passes on 2.1.285:

```bash
claude plugin validate ./blast-radius
```